**Q: With the Claude Code sandbox on, `git worktree add` gives a read-only failure on my Mac. Committing in a second worktree inside my project fails too. Expected?**

Yes to both. Claude Code 2.1.323 (November 12, 2026) changed the sandbox on macOS and Linux so that `git worktree add`, `git worktree move` and `git worktree remove` fail read-only. Commits fail the same way in any worktree (an extra checkout of the repository) that the session wasn't started in or given. Being located inside the project folder is no exception: what matters is whether the session started in that worktree or was given it.